**Q: I'm building a report of when our roles were set up and last changed. The timestamps from the role data source in Anthropic's Terraform provider are RFC 3339 strings, right, and not Unix numbers?**

Yes. In the Anthropic Terraform provider, the `anthropic_beta_rbac_role` data source exposes two timestamps, and both are Strings in the RFC 3339 datetime format. `created_at` indicates when the RBAC (role-based access control) Role was created, and `updated_at` indicates when it was last updated. Both attributes are read-only.

```hcl
data "anthropic_beta_rbac_role" "example" {
  rbac_role_id = var.role_id
}

output "role_created" {
  value = data.anthropic_beta_rbac_role.example.created_at
}

output "role_updated" {
  value = data.anthropic_beta_rbac_role.example.updated_at
}
```

Your report should parse these outputs as RFC 3339 datetimes.